**Claude for Work, the Claude API, Claude Free and Claude Pro: two categories**

Claude for Work and the Claude API are examples of Anthropic's commercial products. Claude Free and Claude Pro are examples of its consumer products. The names are examples of each category and are not presented as complete lists. The split matters when reading about Anthropic's Data Processing Addendum (DPA): the explanation that the DPA is incorporated into the Commercial Terms of Service is written for the commercial group, while the consumer group has separate guidance.